An exam-prep company generates a question bank of about 200,000 tokens for each pilot-licence course. Its developer currently asks Claude Opus 4.7 for the bank in two halves and joins them with a script, which leaves duplicate questions at the seam.

The split exists because the synchronous Messages API caps Claude Opus 4.7's output at 128K tokens. The Message Batches API has a higher ceiling: Claude Opus 4.7 can produce up to 300K output tokens there. This is a beta, and it requires a beta header with this value:

```text
output-300k-2026-03-24
```

Submitting the job to `claude-opus-4-7` through the Message Batches API with that header puts a 200,000-token bank within a single output's limit. The 300K limit belongs to batches only. Synchronous calls stay at 128K tokens, and a bank longer than 300K tokens still has to be divided.